**Surely I have to resend the image data in every Claude request, even after uploading the picture once? Using the Python SDK.**

You don't. Once an image is in the Files API, a Messages API request points to it by ID. The user message's `content` is a list holding your question as a text block and an image block whose `source` names the file:

```python
response = client.messages.create(
    model="claude-opus-5-6",
    max_tokens=16000,
    messages=[{
        "role": "user",
        "content": [
            {"type": "text", "text": "What's in this image?"},
            {"type": "image", "source": {"type": "file", "file_id": image_file.id}},
        ],
    }],
)
```

`image_file` is the result of the earlier `client.files.upload(...)` call. The image is still billed as input tokens when a message uses it. The Files API needs no beta header, requires SDK 0.124.0 or later, and isn't on Amazon Bedrock or Google Vertex AI.